A user who tries to bring a personal GitHub access token into Claude Code leaves a record in the Claude Compliance API activity feed, whether the token was imported, rejected or the import failed. That outcome is always present in `result`, and the way the token was imported is always present as a string in `source`; both fields are required. In responses from `GET /v1/compliance/activities`, the record is a `GitHubTokenImport` object of type `github_token_import`.